**ZoomInfo plugin for Claude: I need to register a developer app first, yes?**

No. The ZoomInfo plugin has no developer app to set up. You connect to the hosted ZoomInfo MCP server and sign in through your browser. What you do need is a ZoomInfo account, which the plugin requires. According to its listing in the Claude plugin marketplace on claude.com, the plugin works in Claude Code and Claude Cowork. Once connected, you describe the go-to-market outcome you want, and Claude selects the ZoomInfo skill and tools for it.